A logistics team runs a shipment-tracking agent on `claude-opus-5-6`. Old carrier lookups clutter the conversation, and the developer wants the API to drop them automatically. He wonders whether picking a different model would give him a non-beta version of that capability.

The feature he needs is context editing, which selectively clears content such as old tool results or earlier thinking blocks from the history. Switching models would not change its status: context editing is in beta on every model, including `claude-opus-5-6`, `claude-sonnet-5-6` and `claude-haiku-5-5`. Requests that use it must carry this beta header value:

```text
context-management-2025-06-27
```

Beta headers give access to experimental features and new capabilities before they join the standard API. With the header set, he sends `context_management` on `/v1/messages` and uses the tool result clearing strategy, `clear_tool_uses_20250919`, for the outdated lookups.